A spreadsheet exporter at a university press crashes on Claude settings data. It assumed every value was true or false, then met a list and a nested object.

In the Compliance API's effective organization settings response (`GET /v1/compliance/organizations/{org_uuid}/settings`), every row of `settings` has `name`, `type` and `value`. The `type` announces the shape of `value` and is one of `boolean`, `integer`, `string_list`, `provisioning_mode` or `data_retention`. These three rows show the variety:

```json
[
  {
    "name": "data_retention_periods",
    "type": "data_retention",
    "value": {
      "chat": {
        "type": "fixed",
        "timescale": "day",
        "duration": 90
      }
    }
  },
  {
    "name": "content_redaction_enabled",
    "type": "boolean",
    "value": true
  },
  {
    "name": "ip_allowlist_ip_ranges",
    "type": "string_list",
    "value": ["10.0.0.0/8", "203.0.113.0/24"]
  }
]
```

The exporter should branch on the row's `type` before formatting: write a boolean directly, join a string list, and render the retention object as a fixed 90 days for chat.